**Wrapping a prompt so a session accepts it (Python)**

A prompt for a Claude Managed Agents (beta) session is nested in two lists. The text goes into a content block, the block goes into the `content` list of an event whose type is `user.message`, and the event goes into the `events` list. In the Python SDK, `client.beta.sessions.events.send` then submits it along with the session's ID.

```python
prompt = {
    "type": "user.message",
    "content": [{"type": "text", "text": "Explain what the test suite covers"}],
}
client.beta.sessions.events.send(session.id, events=[prompt])
```